`ExitWorktree` is a Claude Code tool, added in version 2.1.72, for leaving a session that was entered through `EnterWorktree`. The same release restored the `model` parameter on the Agent tool. That parameter provides per-invocation model overrides, meaning the model can be overridden for an individual call to the Agent tool.